At Henrik's architecture firm, the brand is scattered: templates sit in a shared drive and the style rules are in a wiki. Both are connected to Claude. Henrik was about to download everything and gather it in one folder so that Claude could learn the firm's look.

Build from connectors saves that step. It is a card on a new design system page in Claude, meant for a brand kept in a design tool, a shared drive or a wiki that has been connected to Claude. Claude checks which connectors contain brand or design work, tells Henrik which it found and offers to build from it. For someone with nothing connected, Claude instead asks a few short questions about the brand and drafts from the answers. Design systems are in beta on Pro, Max, Ultra, Team and Enterprise plans. They're not available on Free.